**Decision guide: which Caylent offering matches which need**

Anthropic's case study on Caylent, a cloud consultancy focused on Amazon Web Services, describes three Claude-based lines of work. Each addresses a different problem.

**If the problem is a legacy database that has to move,** the relevant system is Caylent Accelerate, an agentic delivery system built on the Claude Agent SDK. In one reported engagement, a global enterprise SaaS company got a 58% faster migration and shed $600,000 in annual licensing.

**If the problem is operating cloud systems,** the relevant offering is Accelerate for Agentic Cloud Operations. This managed service takes the Accelerate architecture beyond migration, with Claude running on Amazon Bedrock AgentCore. According to the case study, Claude in this offering expedited 70% of remediation work and brought mean time to resolution down by 40%.

**If the problem is getting an organization to adopt AI lastingly,** the relevant practice is ACE, short for Anthropic Consulting and Engineering. Its forward-deployed teams work from inside the customer organization, building integrations and internal capabilities so that adoption sticks. All stages of an ACE engagement run on Claude Code, and customers get access to DevBench, Caylent's internal harness for large engineering backlogs.

The figures above come from particular customer engagements and from Caylent's own offering as reported in the case study. The offerings also differ in what is named as their base: the Claude Agent SDK for Accelerate, Amazon Bedrock AgentCore for the operations service, and Claude Code for ACE.